**QuickDesign skill default for Seedance R2V prompts with `--generate-audio`**

The QuickDesign skill's default rule applies to any Seedance 2.0 reference-to-video (R2V) prompt that meets two conditions together: it uses the `--generate-audio` flag, and it contains quoted speech. Every such prompt gets these two short lines:

```
No music score. No subtitles or on-screen text.
```

The skill, found in the anthropics/claude-plugins-community repository, rules out a longer version of the directive and also rules out an enumeration of ambient sounds in its place.